**Q: Why does Anthropic cap my Claude API usage at all? I'm a paying customer, so shouldn't more traffic just mean a bigger bill?**

Paying for usage doesn't remove the caps. The Claude API enforces two kinds of limit, and it does so for two reasons: to prevent misuse and to manage capacity.

The first kind is the rate limit, a ceiling on requests per minute (RPM) and tokens per minute (TPM). The second is the spend limit, a ceiling on what your API usage can cost in a month. Both come with the usage tier that your organization is on. You can see your values in the Claude Console, and if they're too tight, your organization can request higher limits.